Before adding anything new to Claude, Devon, an operations manager at an online education business, likes to write down what each add-on contains and which address it talks to. A colleague has asked to link Claude with Featurebase, so Devon goes looking for those two details.

The Featurebase plugin's page in the Claude marketplace answers both questions under the heading "What's included". It shows one item. That item is a connector, the component that links Claude to the outside service, and it carries the same name as the plugin: Featurebase. The address it connects to is mcp.featurebase.app.

Devon's note is therefore short. The plugin is Featurebase, its contents are a single connector named Featurebase, and the host is mcp.featurebase.app. He adds the plugin's stated purpose, which is connecting Claude to Featurebase for customer support, feedback, CRM, tickets and help center workflows.